**Decision guide: leaving Claude Opus 5 for a current model**

Teams on the legacy Claude Opus 5 can compare it with four current Claude models. Size does not separate them, because all five have a 1M-token context window and 128K max output on the synchronous Messages API. Prices below are input / output per million tokens.

**To stay in the Opus line,** look at Claude Opus 5.6. It costs $4 / $20 against $5 / $25 for Claude Opus 5, and its reliable knowledge cutoff is Oct 2026 against May 2026.

**To lower the base price further,** consider Claude Sonnet 5.6 at $2 / $10, or Claude Haiku 5.5, which starts from $0.10 / $0.50.

**If recent knowledge decides it,** Claude Opus 5.6 and Claude Sonnet 5.6 both reach Oct 2026. Claude Fable 5.2 and Claude Haiku 5.5 reach Jun 2026.

**If the budget is the limit,** note that Claude Fable 5.2, at $8 / $40, is the one model of the four with a higher base price than Claude Opus 5.

**If the application relies on thinking defaults,** check two properties. Claude Opus 5 uses adaptive thinking, meaning that the model decides how much to think, steered by the effort parameter. This differs from extended thinking, the manual `budget_tokens` mode on earlier models.

| Model | Thinking | Default effort on the Claude API |
| :--- | :--- | :--- |
| Claude Opus 5 | Adaptive | `high` |
| Claude Fable 5.2 | Adaptive (always on) | `high` |
| Claude Opus 5.6 | Adaptive (always on) | `medium` |
| Claude Sonnet 5.6 | Adaptive (always on) | `medium` |
| Claude Haiku 5.5 | Adaptive | `medium` |

An application that leaves effort unset keeps `high` on Claude Fable 5.2 and gets `medium` on the other three current models.